To give users in-client UI and controls for live Zoom media processed on a server, a developer can add a Zoom App SDK frontend and push the backend's outputs to it over WebSocket, SSE, gRPC, or queue workers. Presentation and user interactions then belong to frontend frameworks or Zoom Apps. The media/data plane belongs to Zoom Realtime Media Streams (RTMS). The `zoom-rtms` skill in the partner-built Zoom plugin for Claude labels this architecture optional and common.